**Is `compact-2026-01-12` the right beta for `compactBeforeNextTurn()`?**

*TypeScript agent on the Claude tool runner. I'd like to compact right after each research phase ends, and I was going to reuse the compaction beta that I already send.*

You need a different one. `compactBeforeNextTurn()` is the tool runner (beta) helper for compacting when you choose, and it requires the beta `compact-2026-09-04` instead of `compact-2026-01-12`, which is for server-side compaction through a `compact_20260112` edit. Check your version too: the method is in `@anthropic-ai/sdk` 0.127.0 and later. Its counterpart, `compact_before_next_turn()`, is in `anthropic` 1.7.0 and later and needs the same `compact-2026-09-04` beta. Confirm that your model and platform are supported in the Availability section of `https://platform.claude.com/docs/en/build-with-claude/compaction-on-demand`.